# How to download the remote server and Claude Code for preinstalling on SSH hosts

In an SSH remote session, Claude Desktop runs two programs on the host: a remote server and Claude Code. By default both run from each SSH user's home directory. With `sshHostProgramsPreinstalled` set to `true`, Claude Desktop uploads neither and runs them from a root-owned folder on a Linux host. The key requires Claude Desktop 6.6395.0 or later (6.6395.1 or later on a Mac). These steps fetch the two programs.

**Pick a download machine.** Use a Linux machine that has `curl`, `gpg`, `zstd` and `jq` and can reach `downloads.claude.ai`. The SSH hosts don't need access to that address.

**Look up two versions.** Open the Claude Desktop release notes and find the release that your devices will run. Note its `Bundled Claude Code version` and its `SSH helper version`. The second is the remote server's version.

**Choose the builds.** Run `uname -m` and `ldd --version` on a host. The remote server's build is `linux-amd64`, or `linux-arm64` if `uname -m` prints `aarch64`, and it is the same for glibc and musl. Claude Code's build is `linux-x64`, or `linux-arm64` on aarch64. Where `ldd --version` names musl, it is `linux-x64-musl` or `linux-arm64-musl`.

**Download.** Fill in the versions and run this in an empty folder:

```bash
HELPER="<SSH helper version>"
HELPER_BUILD=linux-amd64
CODE="<Claude Code version>"
CODE_BUILD=linux-x64
curl -fsSL -o helper-manifest.json "https://downloads.claude.ai/claude-ssh-releases/$HELPER/manifest.json"
curl -fsSL -o claude-ssh.zst "https://downloads.claude.ai/claude-ssh-releases/$HELPER/$HELPER_BUILD/claude-ssh.zst"
zstd -d claude-ssh.zst -o server
curl -fsSLO "https://downloads.claude.ai/claude-code-releases/$CODE/manifest.json"
curl -fsSLO "https://downloads.claude.ai/claude-code-releases/$CODE/manifest.json.sig"
curl -fsSL -o claude "https://downloads.claude.ai/claude-code-releases/$CODE/$CODE_BUILD/claude"
```

The folder now holds `server`, unpacked from `claude-ssh.zst`, and `claude`, along with both manifests and the signature file for Claude Code's manifest. Check the downloads against the manifests before you install them.